Oskar, an Owner of his construction firm's Claude Enterprise organization, spots an outdated site-report workflow on a busy Monday. He thinks of pulling it for now and putting it back once he has compared it with the new template. The workflow is a skill, a folder of instructions, scripts, and resources that Claude loads when a task calls for it, and it sits in the organization library, where skills can reach the whole organization. Removing a skill from that library cannot be undone. It permanently deletes the skill and all of its versions for everyone, and people who have it turned on lose it right away. The site managers using it that morning would be cut off immediately, so Oskar should finish his comparison first and remove the skill only once he is certain.